**Getting `invalid_request_error` from Go when I mount a GitHub repo in a Claude Managed Agents session. What format does it expect?**

Look at the repository URL first. Claude Managed Agents (beta) accepts one shape: `https://github.com/<owner>/<repo>`, over HTTPS, with no `.git` at the end. An SSH URL, a `.git` suffix or any other form is rejected with `invalid_request_error`.

Next, confirm that both required fields are set. The type must be exactly `"github_repository"`, and the URL must be present. Field names vary by SDK:

| Field | Go | C# |
| --- | --- | --- |
| `type` | `Type` | `Type` |
| `url` | `URL` | `Url` |

For example, `https://github.com/org/repo` passes, while `https://github.com/org/repo.git` fails. The remaining fields (`authorization_token`, `mount_path` and `checkout`) are optional.